All the test cases for a bakery's wholesale order parser still live in an untracked folder on one laptop. The developer has finished improving the Claude API parser with `/claude-api hillclimb`, and several rounds of runs have made that folder much larger than it was at the start.

If the eval and flow directory aren't already committed when the loop ends, the choice is the same three-way one offered after building an eval: commit the eval, commit the eval plus transcripts, or don't commit. File and size counts are taken fresh, since multiple rounds now exist. Committing the eval is the recommended option. The harness change in the pull request is only half the value. The other half is being able to re-baseline on the next model without rebuilding the eval.